**Test plan: a user profile integration on the Claude API (Python SDK)**

The service under test registers end customers as user profiles and tags their Claude API requests with the resulting `uprof_` ID. The tests mock the SDK client and inspect the calls it receives.

**Test 1: registration runs once per customer.**
Trigger onboarding twice for the same customer and assert that `client.user_profiles.create` was called a single time. `POST /v1/user_profiles` isn't idempotent, so the guard against a second registration has to live in our code.

**Test 2: the ID is persisted.**
After onboarding, the customer record must hold `profile.id`. Later requests read it from there.

**Test 3: every customer request is tagged.**
Exercise each code path that calls Claude for a customer, including retries and background jobs. Attribution is decided request by request, and an untagged call is attributed to no customer.

```python
def test_summary_job_is_attributed(mock_client, customer):
    run_summary_job(mock_client, customer)  # our own job
    kwargs = mock_client.messages.create.call_args.kwargs
    assert kwargs["user_profile_id"] == customer.profile_id
```

**Test 4: raw HTTP paths use the header.**
Any module that bypasses the SDK must send `anthropic-user-profile-id` with the same ID.

**Test 5: registration uses the right credential.**
Check the configuration so that the registration client isn't given an Admin API key (`sk-ant-admin...`), which the `/v1/user_profiles` endpoints don't take. They need a Developer API key or a `workspace:developer` token, and its owner, whether a person or a service account, must hold the developer role or a higher one.